**I'm new to administering Claude Enterprise and can't find the web search toggle. Where should I be looking?**

Look in the Capabilities settings, reached through Organization settings > Capabilities. The Web search switch appears there under the Data sources heading, as shown in Anthropic's Claude changelog entry of December 16, 2026. That switch is for the feature that lets Claude search the web and read linked pages. Capabilities is also where Anthropic told existing Enterprise organizations to select Keep disabled before January 15, 2027 if they wanted web search to stay off, since on that date it would turn on for those that haven't saved a setting. Organizations with HIPAA or CMEK, and those on K-12 programs, aren't affected.